To reuse a large fixed setup across Claude Messages API calls, arrange the prompt so that the unchanging parts lead: tool definitions, system instructions, context, examples. Then set one `cache_control` marker at the point where the reusable material stops. Additional markers are optional, because the system searches on its own for the longest prefix stored by an earlier request. That search, which finds only prefixes that were previously written, is called automatic prefix checking in Claude prompt caching.